# The Agent Names the Server, the Session Brings the Credentials

Claude Managed Agents (beta header `anthropic-beta: managed-agents-2026-04-01`) divides an MCP integration between two resources. An MCP server is an external provider of tools, reached here by URL. The *agent* is a configuration that says which servers exist and which tools are offered. The *session* is a run of that agent, and it attaches a *vault*, a store of credentials. The order is fixed, because a session needs an agent that already exists: the agent comes first, without any auth, and the session with its vault comes second.

## What the agent holds

The body of `POST /v1/agents` has a top-level `mcp_servers` array. Each entry describes a server:

```json
{ "type": "url", "name": "my-tools", "url": "https://my-mcp-server.example.com/sse" }
```

These three fields contain no token or key. Authentication stays out of the declaration because it belongs in a vault.

The same agent also adds an entry to its `tools` array:

```json
{ "type": "mcp_toolset", "mcp_server_name": "my-tools" }
```

The value of `mcp_server_name` repeats the server's `name`, not its URL. This entry can share the `tools` array with the `agent_toolset_20260401` entry, so one agent can have both.

## What the session holds

The body of `POST /v1/sessions` refers to the agent and lists vaults in `vault_ids`:

```json
{
  "agent": "agent_abc123",
  "environment_id": "env_abc123",
  "async_tools": { "type": "enabled" },
  "vault_ids": ["vlt_abc123"]
}
```

The vault `vlt_abc123` contains credentials for the MCP server's URL. Two links result: the name `my-tools` ties the toolset to the server declaration, and the URL ties the vault's credentials to the server.